**How long should I sleep after a 429?**

*Hand-rolled HTTP client for Claude Managed Agents. I hardcoded a 60-second pause because the limits are per minute. Good enough?*

The response tells you the wait, so there's no need to guess. When you exceed a Claude Managed Agents (beta) rate limit, the API answers with HTTP `429`, a body whose inner `error.type` is `rate_limit_error`, and a `retry-after` header. That header's value is the number of seconds to wait before retrying.

```json
{
  "type": "error",
  "error": { "type": "rate_limit_error", "message": "..." },
  "request_id": "req_..."
}
```

In your own client, read `retry-after`, sleep for that many seconds, then resend. If you move to the Anthropic SDK, it reads this header and retries automatically.